`classifyAllShell` is a boolean member of the `autoModeRules` object in Claude Desktop on 3P (third-party mode), a key available since version 6.28899.2. It works in Auto mode, where Claude decides which actions need approval and a check reviews risky actions. With it on, the permission rules that allow Bash or PowerShell commands are suspended, so more of Claude's commands wait for that check.

```json
{
  "classifyAllShell": true
}
```

The example shows the value of `autoModeRules` with only this member set.